**I exported Asset Roll Forward from TRES Finance and can't find the dates of individual transactions. Am I missing a column somewhere?**

You aren't missing anything. Asset Roll Forward (`ASSET_ROLL_FORWARD`) is a summary-level report and has no individual transaction dates in it, according to the tres-report-advisor skill in the TRES Finance plugin for Claude Code. It shows how asset quantities moved overall. When a user needs the summary movement and the transaction detail together, the skill has Claude recommend two exports: Asset Roll Forward for the movement, and Transaction Ledger (`BASIC_RAW_TRANSACTIONS`) for the underlying transactions, which it lists with sender, receiver, amount and chain.